`next.run(request)` is the call inside a middleware closure that yields the response, in the Anthropic Rust SDK (beta). Middleware is your own code that runs around each request. You create it by giving `middleware::from_fn()` an async closure with two parameters, `request` and `next`. The closure awaits `next.run(request)`, does its work, and returns `Ok(response)`. The client builder's `middleware()` method then attaches it:

```rust
let log = middleware::from_fn(async |request, next| {
    let response = next.run(request).await?;
    println!("{}", response.status());
    Ok(response)
});
let client = ClientBuilder::from_env().middleware(log).build()?;
```